A research assistant needs to send one prompt through the web interface of Anthropic's computer use demo from a terminal, without clicking around by hand, and she wants to leave the model and tool settings as they are.

The `verify` skill in the `computer-use-demo` directory of the claude-quickstarts repository includes a script for this, `drive.py`. It depends on Playwright, a browser automation library, installed in any venv:

```sh
pip install playwright && python -m playwright install chromium
```

Its usage line is `drive.py <port> <model|-> <tool_version|-> <prompt> <outdir> [wait_secs]`. Passing `-` for the model or the tool version keeps the default. The last argument is optional, and the wait is 180 seconds when it is omitted. Against the skill's container on port 18501, her command looks like this:

```sh
python drive.py 18501 - - "Take a screenshot, then zoom in on the taskbar and list the icons." out/
```